Yuki runs the help desk at a publishing house. An editor complains that a friend at another company already has a new feature in the Claude app and she doesn't, although her app updates on its own.

The publisher's devices have `releaseChannel` set to `staggered`, Claude Desktop's slower release channel. Devices on `staggered` typically trail the default `stable` channel by 7-14 days. Usually once a week, Anthropic marks a tested release from `stable` as the new `staggered` release, and urgent fixes may be released sooner.

Yuki can tell the editor that features usually follow within that span. She should also pass the trade-off on to whoever owns the setting: the lag covers fixes as well as features, and security fixes are among those that reach `staggered` devices later.